**Does a model support web search or code execution?**

To learn whether a Claude model can use the web search tool or the code execution tool, a client of the beta Models API reads the `web_search` or `code_execution` entry for that model. A true result has a limited meaning: one or more versions of the tool are supported, and other versions might not be. It does not confirm any particular tool version. Both entries, along with an overall `supported` boolean, belong to the object named `BetaServerToolsCapability`.